**Q: We tested one particular version of our agent. How does a PHP session on Claude Managed Agents point at exactly that one?**

Name the version in the `agent:` argument of `$client->beta->sessions->create()`. It accepts an array with three keys: `type` set to `'agent'`, the agent's `id`, and the `version` you want.

```php
$session = $client->beta->sessions->create(
    agent: ['type' => 'agent', 'id' => $agent->id, 'version' => $agent->version],
    environmentID: $environment->id,
    asyncTools: ['type' => 'enabled'],
    title: 'Tested build',
);
```

Put your tested version in the `version` key. Order matters here: a session refers to an agent that already exists, so `$client->beta->agents->create()` must have run first. Managed Agents is in beta, and this code needs PHP SDK 1.0.0 or later.